**Q:** I always assumed the safe move was to crank reasoning up on day one. With Claude's adaptive thinking, what happens if I touch nothing? Our chats use prompt caching and sometimes get harder midway.

**A:** Left alone, a supported model such as Claude Opus 5.6 thinks as much as the request and that model's default effort call for. Effort is the level that governs how often and how deeply Claude thinks. Keep the default rather than raising it in advance, and change it only when your own tests show too much or too little thinking.

Chats that get harder midway have a specific tool: per-message effort. Use it when the right thinking depth changes partway through a cached conversation.